A developer scores his internal Q&A tool by comparing its output with an answer key character by character. Good answers fail whenever they are phrased differently, so the score tells him little.

A model acting as judge can grade on substance instead. In the recorded end-to-end evaluation of the Claude Cookbook guide on retrieval augmented generation (July 2, 2024), Claude 3.5 Sonnet compared each Generated Answer with a reference called the Correct Answer. Differences in wording and non-contradictory extra detail were generally marked correct. Missing critical information or contradicting the Correct Answer was marked incorrect.

Two verdicts show the pattern. An answer giving status code 529 for `overloaded_error` passed although the reference was phrased more formally. An answer naming `type` and `text` as a text delta event's required fields failed, because the reference named `index` and `delta`. He can replace exact matching with this kind of comparison.